**`/steward` in Claude Code**

`/steward [pr] [+bot]` is a bundled Claude Code skill, also reachable as `/ship:steward`. It watches your open pull request in the current session and pushes fixes for review feedback and failing checks. Supported hosts are GitHub, GitLab, Bitbucket and Azure DevOps. The related `/ship` skill reviews the change before it starts watching; `/steward` skips that review. To end the watch, run `/steward stop`.

```
/steward
/steward stop
```